**I deactivated one of our former Owners in the Claude for government admin portal, so the admin API keys she had access to are dead now too, right?**

No. Deactivating a user in the organization admin portal does not revoke admin API keys. The **Deactivate** action on the **Users** page signs her account out everywhere, blocks sign-in to it, and releases her seat, but it leaves the keys alone. Every admin API key she could have seen still works and will go on working until an administrator revokes it.

The test is whether she could have seen a key, not whether you know she used it. Work out which admin API keys were visible to her, and revoke each one as a separate step.